Short on time before harvest, the developer of a vineyard's irrigation dashboard spots a download link in a blog comment: a folder that promises to teach Claude to summarize soil-sensor logs. No author is named.

The folder is an Agent Skill, and Skills should come only from trusted sources. Two qualify: Skills you created yourself and Skills obtained from Anthropic. An anonymous link is neither.

The reason lies in how Skills work. They give Claude new capabilities through instructions and code, so a malicious one can direct Claude to call tools or run code in ways that don't match its stated purpose. A folder labeled as a log summarizer could contain directions that have nothing to do with logs.

The developer writes his own instead: a directory with a `SKILL.md` file describing the summary format. For a spreadsheet with charts, Anthropic's pre-built `xlsx` Skill is a trusted option.